**Browser use overhead figures are approximations**

The browser use tool's published overhead numbers, about 6,600 input tokens for the default `browser_toolset_20260801` members and about 880 more with all four optional members, are approximate. A specific Claude API request can be measured in two ways. The token counting endpoint gives an estimate before the request is sent. The `usage` field of the response reports the exact count afterward.